A partly applied change is possible when a Claude Tag Bundle's repository list is edited and GitHub fails or turns down Claude's requests, or a check on Anthropic's side can't finish: some or all of the edit may be kept. For the Bundle's plugin list, where the trouble is that Anthropic was unable to read the list or finish a check, the edit may likewise have been saved. The Claude Tag API (beta, Claude Enterprise only) reports both situations as HTTP `503`.